How many rep actions a question covers has to be known before attribution starts in Common Room. Claude gets that count from one ungrouped analytics request: `metrics: ["actions"]`, with `groupBy` left out. The filters mirror the scope of the question, using `personaIds` or `memberIds` for who acted, `segmentIds` for a play (a segment) and `repMetrics` for the kind of action. Narrowing by destination pairs `sepDestinations` with `repMetrics: ["recordsAddedToSep"]`. The tool is `commonroom_query_analytics`, and the size-first step is part of the Common Room plugin's roi-attribution skill.